The IT lead at a small fabrication plant has not linked any system to Claude and will not get to it this quarter. She wonders whether the plant's data can be merged anyway.

It can. The data-consolidate skill in Anthropic's Claude for Manufacturing plugin requires no connector, meaning no live link to a plant system. It runs on files alone, and it also runs the other way round, on connectors alone with no files.

When the connections exist, the skill reads three things: the ERP, which is Oracle NetSuite or Infor M3; a CMMS connector for the maintenance system, with Limble as the worked example; and the Microsoft 365 export folder where scheduled exports land. The plugin's README puts it this way: connectors make the data fresher and are never mandatory. The IT lead can start from the exported files.